**Q: Late in a long turn, my agent runs a script that appends rows to an external table. Anything to worry about in self-hosted Claude Managed Agents on Kubernetes?**

A: Duplicate rows are the risk. On Kubernetes and Docker Compose, a sandbox stops after about 1 hour, even mid-turn, and the turn continues in a new sandbox. A tool call interrupted by that stop runs again from the start, so rows appended before the cutoff could be appended a second time. The exception is a tool call that your client approved, which returns an error instead of running again. For long turns, avoid commands that cause harm if they run twice, and have the agent upload or push its work as it goes.